# Worked example: three settings files in one Claude Code session

A developer has three Claude Code settings files, all in the same JSON format.

| File | Purpose | Sets `model`? | Has `permissions.allow` entries? |
|---|---|---|---|
| `~/.claude/settings.json` | settings wanted in every project | yes | yes |
| `.claude/settings.json` | the project's settings | yes | yes |
| `.claude/settings.local.json` | personal settings for this project | yes | yes |

No managed settings exist, and the session was started without the `--settings` flag.

**Which model value applies?** For most single-value keys, `model` among them, Claude Code takes the value from the highest-ranked file. The order from the bottom is `~/.claude/settings.json`, then `.claude/settings.json`, then `.claude/settings.local.json`, so the local value is used. Had the `--settings` flag or managed settings supplied a model, that value would have outranked all three files.

**Which allow rules apply?** All of them, because most lists, including `permissions.allow`, merge across files rather than replacing one another.

**Where does a new setting go?** The developer wants a notification hook in every project. It goes in `~/.claude/settings.json`, which accepts permissions, hooks, model and environment variables just as the project file does, and which also suits general allow rules or a preferred model. A preference for this one repository goes in `.claude/settings.local.json`, which is gitignored when Claude Code saves a setting to it.

**Is a restart needed?** Usually not. Claude Code reads each of the three files at session start, and most edits apply to the session already running.